**Q: Funny thing, my eval results for our Claude app show `cost_usd` as `$0.00` on every row. Quality scores look fine, so can I ignore it?**

No, treat it as a bug in the runner (the script that executes your app on each test case and records metrics). A zero in a column that should never be zero is not a result. The same suspicion applies to a `latency_s` of `0.0`, an empty `usage`, or any metric that is a flat constant across all cases. These are almost never real measurements. The usual causes are a field-name mismatch, a lookup that failed silently, or a default value that papered over an exception. Check the runner for those three, and hold off on presenting the numbers until you have found the cause.